Keeping content longer than the standard retention window is an exception on Claude Platform. Anthropic does it rarely, for instance when an ongoing investigation needs material that a safety review has confirmed to be severely harmful. An organization with Access Transparency enabled learns of each such case, since the action is recorded where the customer can read it. On the Compliance API Activity Feed, the entry has the type `cmek_preserve`.